**Overlapping sub-queries and repeated text in Claude's context**

Splitting a question about return shipping into "refund policy" and "shipping fees" can surface the same help article paragraph twice when the tool emits a separate list for each sub-query. A Claude API application pays input tokens for both copies. Printing the paragraph a single time, marked with both queries and still under its citation label, removes the duplicate. This deduplication is worthwhile only if repeats are more than a small share of input, and search results already sitting in earlier turns are left unedited.